**Guiding a user through a process one step at a time**

When a Claude Code slash command has to lead someone through several stages, it can number the steps so they are clear, run Bash commands to bring in context, pause at decision points where the user gives input, and suggest what action to take next. Anthropic's plugin-dev plugin names this design in the `advanced-workflows.md` reference of its command-development skill, where those four traits are the key features of the sequential workflow command.